**One assignment, opposite surprises**

A developer at an aquarium assigns a custom "Exhibits" role to a curator and expects it to decide whether her prompts reach the company's checking server. It has no effect. In Inference hooks, the Claude Enterprise feature that sends prompts to an AI security server for allow or deny verdicts, an assigned role counts only when the member is set to **Custom roles**, and the curator is set to **User**.

The consequence depends on **Inspect**, under **Who is inspected** with **Limit by role** on:

* **Everyone except excluded roles**, with "Exhibits" excluded: the curator is still inspected.
* **Only selected roles**, with "Exhibits" selected: the curator is not inspected.

A member set to **Owner** gets the same two results. For the assignment to take effect in either mode, the curator must be set to **Custom roles**.